**`version` (Managed Agents agent on Amazon Bedrock)**

`version` is a number field, in int32 format, on the agent object of Claude Managed Agents on Amazon Bedrock (beta). It holds the agent's current version. The count starts at 1, so the response to Create Agent (`POST /anthropic/v1/agents`) for a new agent includes `"version": 1`. From there the value increments when an update changes the agent.